**My app has a research chat that needs web search and a math chat that needs code execution. Can each conversation get its own set of Claude server tools?**

Yes, by creating one `ClaudeLanguageModel` per tool set. In Claude for Foundation Models (beta Swift package, OS 27 betas), `serverTools` is configured on the model, not on `LanguageModelSession`, because the session type belongs to Apple. Build two models and give each session the one it needs:

```swift
let research = ClaudeLanguageModel(name: .sonnet5, auth: auth, serverTools: [.webSearch(maxUses: 5)])
let math = ClaudeLanguageModel(name: .sonnet5, auth: auth, serverTools: [.codeExecution])

let researchSession = LanguageModelSession(model: research)
let mathSession = LanguageModelSession(model: math)
```

Server tools are the ones Anthropic runs on its own infrastructure: web search, web fetch and code execution.